Kenji's interior-design app needs users to drag a budget slider, choose an exact wall color and fill in three room measurements. He has been squeezing these into multiple-choice questions with buckets like "low, medium, high", and users find the results too coarse.

He is stretching `AskUserQuestion`, the Claude Agent SDK tool for clarifying questions, which tops out at 4 options per question and uses short string labels. Sliders, color pickers and multi-field forms call for a custom tool. Kenji defines one in the SDK and gives it an input schema that matches the values his UI collects.

His plumbing can stay familiar. The round-trip pattern in Anthropic's TypeScript AskUserQuestion HTML previews demo, where the server waits on a promise and the browser resolves it, is identical for the custom tool.